A site reliability engineer hears complaints that sessions on the company's Claude Code self-hosted runners take a while to begin. He wants numbers showing how long passes between a work order and a runner being ready, and then until it is actually working.

Claude Code 2.1.330 added two metrics to the self-hosted runner's `/metrics`:

```text
claude_code_self_hosted_runner_order_to_registered_seconds
claude_code_self_hosted_runner_order_to_first_session_seconds
```

The first measures seconds from the work order being issued to registration being accepted, and it appears on orchestrator-spawned runners. The second measures seconds from the work order to the first session being handed over, on runners started for a session. Which one he sees on a given runner depends on those conditions.